The system prompt of the Acme Insurance claims adjuster agent, the example agent in the Claude Cookbook's "Cost Optimization on the Claude API" guide, does three jobs. It assigns the agent's persona, it specifies the desired shape of the response, and it embeds a full underwriting manual of roughly 12K tokens. The manual comes from `assets/policy_manual.md`. Along with the tool schema, this prompt makes up the agent's fixed prefix.